Five similarly named objects show up in a cluster at a theater ticketing nonprofit, and the volunteer engineer cleaning up a breached Claude connection can't tell which holds what.

In a Helm install of an MCP tunnel for Claude Enterprise, these are the Secrets that store credentials:

| Secret | Contents |
| --- | --- |
| `mcp-tunnel` | The certificate authority (CA) and server certificate that setup stores |
| `tunnel-ca` | Your own CA |
| `tunnel-tls` | Your own server certificate |
| `tunnel-connect` | The connect token |
| `tunnel-setup` | The setup token |

When a tunnel is compromised, the engineer deletes `mcp-tunnel` along with every Secret created for a token, a CA or a certificate. Running `kubectl -n mcp-tunnel get secrets` shows the real names, which matter because a name changes when a connect token or your own CA is replaced.